To find which release of Anthropic's Ruby SDK first supported a given Claude model between April and July 2026, work back through the dates. On 2026-07-24, version 1.59.0 brought `claude-opus-5`. On 2026-06-30, version 1.52.0 brought `claude-sonnet-5`. The 2026-06-09 release, 1.47.0, covered both `claude-fable-5` and `claude-mythos-5`. Earlier still, 1.44.0 (2026-05-28) introduced `claude-opus-4-8`, and 1.35.0 (2026-04-16) introduced `claude-opus-4-7`.